**`disableCommandPluginSources`**

`disableCommandPluginSources` is a Claude Code managed setting that affects plugins with a `command` source, where a command declared by the marketplace produces the plugin. With the setting in place, Claude Code refuses to run that command, and an install or update stops with:

```text
Command-sourced plugins are disabled by your organization's managed settings
The plugin was not installed or updated and its command was not run.
```

Ask your administrator whether the plugin can be published from a source type the policy allows.